**The `GalleryView` example for the Zoom Video SDK**

`GalleryView` is a sample class in the custom video guide of the partner-built Zoom plugin for Claude. It shows up to `maxPerPage` participants, 25 by default, in a grid. Columns are the square root of the count rounded up, rows are the count divided by columns rounded up, and the container's `clientWidth` and `clientHeight` are split into cells. Every cell renders at quality 2. Both `addParticipant` and `removeParticipant` call `updateLayout()` to recompute the grid.

```javascript
const count = Math.min(this.participants.length, this.maxPerPage);
const cols = Math.ceil(Math.sqrt(count));
const rows = Math.ceil(count / cols);

const cellWidth = this.container.clientWidth / cols;
const cellHeight = this.container.clientHeight / rows;
```